**Finding a search box versus checking a chart**

Locating a site's search field and confirming that a chart has rendered are different jobs for the Claude API's browser use tool (`browser_toolset_20260801`). The chart check depends on rendering state, which, like images and visual layout, calls for a `screenshot`. The search field is better found from the page's structure, since that kind of observation yields references usable in the very next action and often costs fewer input tokens on a typical page. The member that provides it is `read_page`, and calling it before taking a screenshot is the recommended order.